A checklist item reading "switch to our own encryption key" has been assigned to a junior engineer at a subtitle-translation service, sized as a ten-minute settings change on the busy Claude Platform workspace that handles all jobs.

The item refers to attaching a customer-managed key, an encryption key that the customer controls. It deserves a bigger estimate for two reasons. Attaching a key is permanent, so there is no undo if the team dislikes the result. It also turns off some features, and the translation pipeline may depend on one of them.

Before attaching anything, the engineer should check which features a customer-managed key turns off and compare that list with what the workspace uses. Scheduling matters as well: on a workspace that already serves traffic, the key can take up to a day to take effect.